The night before a board meeting, a chief of staff is assembling slides and finds three copies of the revenue model in different folders. He does not know which one finance signed off on, and a wrong figure in front of directors would be hard to walk back. Rockhopper MCP, which connects a team's governed files to an AI assistant and is listed in the Claude marketplace, names reports and board decks as one of its uses. It lets the user pull the latest approved version of a model or metric directly into the draft. Rockhopper says this keeps users from working from a stale copy. The revenue model would need to be enrolled in the company's Rockhopper workspace from OneDrive, SharePoint or Google Drive.